**Am I right that in the Anthropic Ruby SDK, the message built up from a stream is supposed to be identical to what a non-streaming call returns?**

Yes. The repository's CLAUDE.md requires the accumulated message to equal the non-streaming `Message`, on both the GA and the beta API. To get there, every field of `RawMessageDeltaEvent` and `MessageDeltaUsage`, and of their `Beta` twins, gets folded in, and both the GA and beta `resources/**/streaming_test.rb` suites test it. Watch for one quiet failure: a branch that names `Models::X` but not `Models::BetaX` silently does nothing on beta streams. The guide notes that each of these assumptions has bitten the accumulator at least once.